**Q: Several queue consumers, lots of Zoom meetings. What key do I partition on?**

Use `meetingId` or `hostUserId`. That is the recommendation in the Zoom plugin's distributed meeting fallback reference (anthropics/knowledge-work-plugins), an architecture for high-volume meeting creation with resilient event processing. Its stated purpose is that all updates for one meeting land on the same consumer shard, a shard being one slice of the stream handled by a consumer.

The advice covers both streams in the design. Command streams belong to the command plane, which handles REST meeting creation and update APIs. Event streams belong to the event plane, which handles webhook ingestion and asynchronous projection into a meeting state store.